**The one-turn reminder pattern in Python**

The turn-scoped system message (Claude API beta `mid-conversation-system-clear-at-2026-08-21`) delivers a single-turn reminder as an append, so preserved thinking stays valid. Preserved thinking is the check, on models such as Claude Fable 5.2, that a replayed `thinking` block still matches the conversation that produced it. The message goes directly after the user message holding the relevant `tool_result`:

```python
messages.append({"role": "system", "clear_at": "next_user_message", "content": "Rerun the linter after this fix."})
```

Only `text` content is allowed. A `cache_control` marker is not, so the cache breakpoint is set on the user turn just before. On Sonnet 5.5, do not add one after every tool result.